Oona, an account manager at a marketing agency, asked for a connector last week and has been checking her inbox for an answer. Nothing has arrived, although the IT team says it has already decided.

If the team refused it through the Claude API's Deny Connector Request endpoint, `POST /v1/organizations/connector_requests/{directory_connector_id}/deny`, no message is coming: members are not emailed about the denial. The outcome is shown to them in claude.ai, so that is where Oona should look. An IT team that wants people to get an email has to send it themselves.

The endpoint denies every member waiting on one directory connector. It is part of the Connectors API, which is in beta, needs the header `anthropic-beta: ce-connectors-2026-09-16`, and is available to Claude Enterprise organizations only, not Claude Platform (Claude Console) organizations or organizations with HIPAA readiness enabled.